One variable can be skipped when you prepare the Workload Identity Federation environment for `setup init`, which initializes MCP tunnels on Claude Platform during their research preview. The setup component works out which service account to use by deriving it from the federation rule, so nothing extra has to identify that account. The variable it does not need on its own is `ANTHROPIC_SERVICE_ACCOUNT_ID`.